No affiliation with Google and no endorsement by Google: that is the disclaimer attached to one Claude extension that operates the Google Chrome browser. The extension lets Claude manage tabs, navigate, read page content and automate the browser using Chrome's AppleScript API. This disclaimer appears on the Claude plugin marketplace listing for Control Chrome.